**Q: Is there a fill-in-the-blanks sentence for summing up how a competitor pitches itself?**

Yes. The competitive-brief skill in Anthropic's product-management plugin extracts each competitor's positioning with a positioning statement template:

```
For [target customer] who [need/problem], [Product] is a [category] that [key benefit]. Unlike [competitor/alternative], [Product] [key differentiator].
```

The first sentence captures who the product targets, the need or problem those customers have, the category the product belongs to and its key benefit. The second sentence names the competitor or alternative it is set against and states the key differentiator. The skill applies the template to every competitor in the analysis.